An odd-looking calculation, or a function unlike its counterparts, can be checked in several ways: by reading the git history, by following a commit back to the pull request that introduced it, or by comparing it with patterns in the rest of the repository. Anthropic's case study describes an AI reviewer that picks among such moves autonomously, which CEO Daksh Gupta likened to the work of a detective or investigative reporter. The reviewer is Greptile's agent, and the orchestrator behind it is the Claude Agent SDK.